**Briefing for a client's Ramp admin: what NumbersGame Ramp access involves**

An accounting firm may ask a client to connect its Ramp business to NumbersGame Ramp, a plugin on the Claude marketplace. The plugin lets the firm read that Ramp business in Claude beside the client's QuickBooks Online or Xero books. The points below are the ones that the plugin's listing states.

**Who approves.** The client's Ramp admin does. The approval happens on Ramp's own consent screen, and the access granted is read-only.

**Who can end it.** The accounting firm can disconnect the access whenever it chooses.

**What the plugin cannot do.** It never creates, approves, pays or changes anything in Ramp. It does not take over the sync to the books either, which Ramp's own accounting sync continues to perform.

**What happens to records.** Numbers Game says that it does not store Ramp records. Records are read when a user asks and are then passed to Claude.

**What is held back.** Employees' bank details, phone numbers and email addresses are never passed on, according to the listing.

**What must be in place.** The plugin has two requirements: a Numbers Game account with the Ramp integration switched on, and a Ramp business connected to a company.